`LegacyAPIResponse` was the single return type of `.with_raw_response` in the `anthropic` Python SDK 0.x, whether the client was synchronous or asynchronous. Version 1.x replaces it with two classes: a sync client hands back `APIResponse`, and an async client hands back `AsyncAPIResponse`. Neither class is new to the SDK, because `.with_streaming_response` was already returning them before the upgrade.

| Accessor | 0.x | 1.x |
|---|---|---|
| `.with_raw_response`, sync client | `LegacyAPIResponse` | `APIResponse` |
| `.with_raw_response`, async client | `LegacyAPIResponse` | `AsyncAPIResponse` |
| `.with_streaming_response` | `APIResponse` / `AsyncAPIResponse` | unchanged |

Code that goes through `.with_streaming_response` therefore needs no edit when moving to 1.x.